**Worked example: two colleagues who want Claude on their phones**

Priya and Marco are about to spend a week traveling, and both want to have Claude with them while they are away from their desks. Priya's phone runs Android, and Marco's phone runs iOS. Priya asks whether she is left out, since she has only heard Marco talk about a Claude app for his phone.

She is not left out. Anthropic offers Claude mobile apps for Android as well as for iOS, so each colleague can bring Claude on the trip using the phone they already own. Marco's app is Claude for iOS, and Priya's is Claude for Android.

Before leaving, each of them wants to read more about their app. Both open the Claude Mobile apps collection in the Claude Help Center, where the articles are sorted under three headings. Marco goes to the heading Claude for iOS, and Priya goes to Claude for Android. The third heading, General, is not named for either platform, so both of them look through it too.